To decide what to work on now and what follows, an Etsy seller needs the upcoming holidays and seasons with dates attached. A start date, the date of the holiday and the clean-up week are all supplied by one skill in the Seasonal Planner for Etsy plugin from the Claude marketplace. A question such as which season to prepare for is handled by that skill, seasonal-calendar.